**Worked example: an aggregate Clarity rate has shifted**

Suppose an analyst notices that an aggregate behavior rate in Microsoft Clarity has changed, and wants to know why before blaming the site's user experience (UX). The Clarity Insights Skills - Automations.app plugin on the Claude marketplace has three skills that, by the descriptions in its listing, bear on this situation.

*Checking the data.* If the analyst is working from an authorized, sanitized result of the Microsoft Clarity Data Export API, `clarity-data-export-window-limit` can review it. The skill diagnoses issues such as UTC rolling windows, the three-dimension limit, quotas and the row cap. If no export exists yet, the same skill can plan a secure, bounded aggregate export contract.

*Checking the measurement.* A trend can move because of a break in what is being measured. The skill `clarity-consent-coverage-discontinuity` identifies whether the change plausibly reflects a discontinuity in consent, masking, tracking or retention rather than a UX change. It also prescribes privacy-preserving measurement. The word "plausibly" is the listing's own, so the finding is about plausibility.

*Checking the mix.* An overall rate can also move when its composition changes. With `clarity-cohort-mix-decomposition`, the change is explained by separating the rates within each cohort from shifts in composition by device, source or page template. The skill does this with a numerator and denominator that are compatible.

The order shown here is only illustrative. Taken together, the three checks cover export constraints, measurement discontinuities and cohort composition.